Claude has just handed a café owner a clean, well-formatted supplier comparison, built from the detailed brief he wrote. It looks ready, and he is about to forward it to his business partner.

Anthropic's AI Fluency Index report (February 2026) describes this as the perfect moment to pause. When an AI model produces something that looks good, it advises asking three questions: Is this accurate? Is anything missing? Does this reasoning hold up? In the study's Claude.ai data, polished outputs coincided with lower rates of critical evaluation, even though users went to greater lengths to direct Claude's work at the outset. Careful direction and careful checking were different behaviors in that data.

Before forwarding, the owner can verify the figures that matter, consider what context Claude might have lacked, and ask Claude to explain its rationale for the comparison.